**Q: The one-hour prompt cache replaced the five-minute one at no extra charge, didn't it?**

No, on both counts. Extended prompt caching, announced on May 22, 2025 for the Anthropic API, added a choice rather than a replacement. Developers can keep the standard 5-minute time to live (TTL), the period for which a prompt stays cached, or opt for an extended 1-hour TTL. The 1-hour TTL is 12 times longer than the standard one and comes at an additional cost. Anthropic said the longer option can reduce expenses for long-running agent workflows, and it released the feature in public beta.